**Capping adaptive thinking at a fixed token count on the Claude API**

*I've always limited Claude's reasoning with `budget_tokens`. I assumed it applies to every thinking mode, but I'm getting:*

```text
thinking.adaptive.budget_tokens: Extra inputs are not permitted
```

That assumption doesn't hold for adaptive thinking, which takes no token budget. Sending the field produces this 400 `invalid_request_error`. Delete `budget_tokens` from `thinking` and set effort instead: raise it for requests that need more reasoning, and lower it for those that don't.

To see what an effort change does, compare `usage.output_tokens_details.thinking_tokens` before and after. Keep the top-level effort the same for a whole conversation, since a change can make cached content stop matching.